A family that rents out storage units is known for treating tenants personally, yet enquiries sit unanswered for hours. The owners hesitate to automate replies because they fear sounding cold.

Aki KB, a Chilean storage rental company, had the same concern before using Vambe, the Chilean startup whose Claude-powered platform automates sales conversations. According to the Claude Platform case study on Vambe, Aki KB's response times dropped from two to three hours to seconds. Its team explained: "One of our biggest fears was losing our personal touch—we've always been known for that. That's why it was so important to find the right mix between technology and human service, and Vambe delivers that perfectly." That assessment is Aki KB's own.